**Triage-agent arms on Claude Sonnet 5: three timings for the same two changes**

Anthropic's triage-agent test of August 2026 ran Claude Sonnet 5 on the Claude API with the 5-minute prompt cache. Three arms began at low effort, then switched to the default effort and added one tool, two changes that break the cache. Only the timing varied. Making both changes on the first request after the first compaction (the summarizing of a long context) cost $0.75 USD per session. Making them on the request that triggered that compaction cost $0.92 USD, and making them mid-session, at requests 12 and 17, cost $0.95 USD.